**Q: I assume an agent on the CloudBees Unify MCP Server always gets handed every tool at once. Correct?**

That assumption is mistaken. The CloudBees Unify MCP Server, a connector between AI agents and the CloudBees Unify DevSecOps platform, allows tool access to be scoped per request. Its Claude marketplace listing gives the purpose: an agent receives only the tools relevant to its task. The connector's tools span several areas, including automation tools such as `automation_stop` and feature flag tools such as `flag_configuration_get`. Because the scoping applies to each request, a request about feature flags and a request about workflows can each give the agent a different selection.